Choosing which runtime fields a hillclimb eval report on Claude Platform surfaces is done with a `PerfField[]` array called `perf_fields` in `state.json`. Without that array, the renderer falls back to its default set of fields. Including a grading rubric as free prose takes a different field: the markdown text goes into a string named `metrics_md`. Neither one is required by the v2 schema.